A drone-hobbyist forum tracks how often its assistant on `claude-opus-5` declines a question. The counter reads zero for weeks, although moderators have watched it decline on screen. The forum's Go, Java, and PHP services all check the last stored reply after streaming.

The services use the SDK helper for message threads, a beta feature (header `message-threads-2026-08-12`) that sends only new messages each turn. Streaming and fetching the finished response look like this:

| SDK | Stream a turn | Finished response |
| --- | --- | --- |
| Go | `thread.SendStreaming(ctx, params)` | `thread.LastMessage()` |
| Java | `thread.sendStreaming(...)` | `thread.lastMessage()` |
| PHP | `$thread->sendStream(...)` | `$thread->lastMessage()` |

The methods in the last column never show a refusal. After one, they return the response from the turn before, or nothing when the refused turn was the first. To count correctly, each service watches the stream's events for `stop_reason: "refusal"`.